**Q: Does the Everlaw integration for Claude say anything about confidentiality on active cases?**

It does, in a single sentence. Everlaw's listing in the Claude marketplace says: "Stay in control and move faster on live matters without risking confidentiality or defensibility." That sentence makes two promises about work on live matters, namely that users keep control and that they move faster. It also names two things that the listing says are not put at risk, confidentiality and defensibility. These are claims made by the Everlaw listing on claude.com about connecting an Everlaw database to Claude.